The iOS High-Level Scenarios page belongs to the video-sdk skill of the partner-built Zoom plugin, which lives in Anthropic's knowledge-work-plugins GitHub repository. It lists five use cases for apps built with the Zoom Video SDK on iOS, numbered in this order: concierge mobile sessions, premium creator rooms, mobile field diagnostics, iOS-first support escalation, and training cohorts. Each use case gets a heading and two short points describing what such an app includes.